**The Limits of a Lever**

An eval hill-climb has one lever at a time. In the `/claude-api hillclimb` workflow, a developer picks an artifact inside a Claude-powered app, reads failing cases, edits the artifact and reruns a fixed eval. Pulling that lever moves only those failures that the artifact causes. Early rounds find plenty of them, because obvious content gaps are common. Filling those gaps changes the population of failures that remain: more and more of it traces to the grader, the harness, the way the artifact is organized, or chance.

The observable symptom lives in the test score, the score on cases not read during iteration. When it stays inside the noise band for two or three rounds running, and the edits were ones that ought to have helped, content iteration pauses for a round. That round classifies the train failures still open into five root causes: artifact gap, grader disagreement, harness/infra, structural and variance.

Two results of the classification show that the lever itself may be spent.

The first is variance. Rerun identical code and watch the cases that switch between pass and fail. If that churn is as large as the round-over-round delta, the climb is at the noise floor for this lever. The response is to report the best variant so far and offer two ways on: raise the number of reps per case, or change the target.

The second is a failure that matches no bucket. Forcing it into the nearest category would discard what it indicates, which is that the tuned artifact may not be what limits that slice of cases. Here too the move is to offer the user a different target.